**I ran a GET on `/v1/sessions/$SESSION_ID/events` hoping to watch my managed agent work live. Wrong URL?**

One suffix short. In Claude Managed Agents, that path with GET is for polling a session's events. The server-sent events (SSE) stream lives at the same path plus `/stream`, and you open it with `curl -N`. Both requests take the same common headers, including the `managed-agents-2026-04-01` beta header:

```bash
HEADERS=(
  -H "Content-Type: application/json"
  -H "x-api-key: $ANTHROPIC_API_KEY"
  -H "anthropic-version: 2026-10-21"
  -H "anthropic-beta: managed-agents-2026-04-01"
)

curl -N https://api.anthropic.com/v1/sessions/$SESSION_ID/events/stream \
  "${HEADERS[@]}"
```

The response is a series of events such as `session.status_running`, `agent.message` and `session.status_idle`. Drop `/stream` again whenever you want to poll.